**Need a copy-paste request body to kick off tool calling with Claude from the terminal. Smallest realistic one?**

This body opens a tool-use exchange on the Claude Messages API. Pass it to curl with `-d` against `https://api.anthropic.com/v1/messages`, with the `Content-Type: application/json`, `x-api-key` and `anthropic-version: 2026-10-21` headers:

```json
{
  "model": "claude-opus-5-6",
  "max_tokens": 16000,
  "tools": [{
    "name": "get_weather",
    "description": "Get current weather for a location",
    "input_schema": {
      "type": "object",
      "properties": {
        "location": {"type": "string", "description": "City name"}
      },
      "required": ["location"]
    }
  }],
  "messages": [{"role": "user", "content": "What is the weather in Paris?"}]
}
```

It has four top-level fields: `model`, `max_tokens`, `tools` with one `get_weather` definition, and `messages` with the user's question. When `claude-opus-5-6` responds with a `tool_use` block (its request to call the tool), you send the result back in a second request.